**Syntax for starting a Ralph loop? Flags?**

The Ralph Loop plugin provides `/ralph-loop <PROMPT> [OPTIONS]`, which starts a Ralph loop, a repeated run of the same prompt, in the current Claude Code session. It takes two options. `--max-iterations <n>` sets the maximum number of iterations before the loop stops automatically. `--completion-promise <text>` sets the promise phrase that signals the task is complete. The plugin's usage examples show one option each:

```
/ralph-loop "Refactor the cache layer" --max-iterations 20
/ralph-loop "Add tests" --completion-promise "TESTS COMPLETE"
```